`docker-compose.yml` in Anthropic's archived riv2025-long-horizon-coding-agent-demo repository specified a `claude-opus-4-5` model ID, which LEARNINGS.md shows with its ending masked as `claude-opus-4-5-XXXXXXXX`. LEARNINGS.md describes it as a non-Bedrock format with no `us.` prefix and says that this format is not valid for Bedrock cross-region inference profiles. For comparison, the `Makefile` default in the same project was `us.anthropic.claude-opus-4-6-v1`.